One credential has powered a veterinary chain's read-only overview of its Claude add-ons for months. When a developer reuses it to publish a new appointment-notes helper, she assumes it must work, since the address she calls is identical.

The address is shared, but the permission is not. In the Plugins API, which is available to Claude Enterprise organizations only, `/v1/organizations/plugins` serves two operations, and the HTTP method decides which one runs:

| Request | What it does | Scope required |
| --- | --- | --- |
| `GET /v1/organizations/plugins` | Lists the organization's plugins | `read:plugins` |
| `POST /v1/organizations/plugins` | Creates an organization-owned plugin | `write:plugins` |

A scope is a permission carried by the Enterprise Admin API key that both calls need. Her overview page only lists, so `read:plugins` covers it. Publishing the helper is a `POST`, so that job needs a key with `write:plugins`.